**What `mcp__memory` stops**

With `mcp__memory` listed in `disabledBuiltinTools`, Claude in Claude Desktop on third-party (3P) stops both reading and saving memory notes, the Markdown files where it records what it learns about a user. This holds in tasks, chats, and scheduled tasks, whether or not they belong to a project. Code sessions are the exception: Claude Code keeps its own memory there, and the entry has no effect on it. The entry works in Claude Desktop 19.9903.0 or later.